`custom_tool_use_id` is the field of a Claude Managed Agents `user.custom_tool_result` event that says which custom tool call the result answers. Its value is the `id` of the matching `agent.custom_tool_use` event, an event ID such as `sevt_abc123`. Inside a TypeScript event loop built on the beta SDK methods under `client.beta.sessions.events`, that value is `event.id`:

```typescript
{
  type: "user.custom_tool_result",
  custom_tool_use_id: event.id, // event is the agent.custom_tool_use event
  content: [{ type: "text", text: "All 42 tests passed." }],
}
```